Members of a yoga studio keep getting turned away when they tap into a live class from the studio's app, and the messages differ from person to person. Tomás, the studio's contract developer, needs to know what each one means.

The troubleshooting guide for the Zoom Meeting SDK, part of the partner-built Zoom plugin in Anthropic's `knowledge-work-plugins` repository, lists four join errors with a possible cause for each:

- "Invalid signature": the JWT, the token that serves as the signature, may be malformed or expired. Regenerate the signature server-side.
- "Meeting not found": the meeting number may be invalid. Verify that the meeting exists.
- "Wrong password": the password may not match. Check the meeting password.
- "Meeting locked": the host may have locked the meeting. Contact the host.

Tomás handles the signature on his server, while a locked class goes to the instructor who hosts it.